**Q: I write product copy and don't code. What changed day to day for the Brex content designer who picked up Claude Code?**

Andy Reed, Senior Content Designer at Brex, stopped depending on engineers for small text changes. Before he used Claude Code, Anthropic's agentic coding solution, updating a simple string meant filing a ticket and waiting for an engineer to do it. With Claude Code he made pull requests (PRs), the proposed code changes, directly himself. Speaking to Anthropic for an article dated October 30, 2025, Reed said: "I don't know how I would have gotten even half my work done in the past month without Claude Code."